**Claude Tag in Slack says it needs Opus 5 for my personal connectors. Fix? And will fixing it switch my thread to Opus 5?**

Ask your admin, the person who manages your organization's Claude account at claude.ai, to turn Claude Opus 5 back on for the organization. Once it's on, go back to the thread and ask Claude again.

Your thread won't change models. It keeps running on the model it was already using. Claude Opus 5 is required because Claude uses it for the checks it runs on tasks involving personal connectors (the connectors on your own claude.ai account), and that requirement applies whichever model the thread runs on.